Agent Skills, as Anthropic's webinar on the feature describes them, change Claude from a conversational assistant into a specialized agent. In that role Claude executes complex, repeatable workflows tailored to a user's specific needs. The webinar calls this the Skills mental model: Claude moves from generalist to specialist for particular workflows, with access to the user's tools and processes.